A vice president reviewing a draft plan sees three problems. One slide asks for a number the research lacks, a useful statistic fits nowhere, and some figures are in the wrong form for their slide. He asks how each should be handled.

These match the three gaps named in the Content Mapping Reference of the pitch-deck skill, in Anthropic's Pitch Agent plugin (anthropics/financial-services). Missing data means the template requires data not in the sources; the fix is to flag it for the user or search for additional sources. Extra data has no place in the template; the fix is to confirm whether it should be excluded or the template adjusted. A format mismatch means the data exists in the wrong format; the fix is to transform it to the required format. All three are resolved before populating.